HIPAA ineligibility applies to Claude Managed Agents (beta) as a whole, reaching all of its sub-features. Permission policies, which control which agent, MCP and custom tool calls can run, are one such sub-feature and carry the same "Not eligible" status. Three endpoints are applicable: `/v1/agents`, `/v1/sessions` and `/v1/environments`. Unlike the zero data retention status, which excepts self-hosted Managed Agents under Legacy ZDR, the HIPAA status comes with no stated exception.